A songwriter has memorized four words from an AI course: Delegation, Description, Discernment, Diligence. She treats them as a checklist to run once from top to bottom, and it doesn't match how her sessions with an AI system actually go.

In Anthropic's 4D Framework, the AI Fluency Framework, these four competencies are arranged as the Two Nested Loops. Description and Discernment make up the inner loop, which runs inside the work. Delegation and Diligence make up the outer loop, which runs around the work. For her, the back-and-forth over a verse belongs to the inner pair. Choosing what the AI gets to touch, and answering for the song when it is released, belongs to the outer pair. Claude Academy's AI Fluency for Creative Work course teaches this arrangement in "The 4D Framework" lesson.